A video-captioning pipeline runs on an Azure VM Scale Set that has two user-assigned managed identities, one for storage and one meant for Claude API access. The developer needs a token for the second one.

Workload Identity Federation exchanges a Microsoft Entra token for an Anthropic access token. On VMs and VM Scale Sets, the Entra token comes from a GET to the Azure Instance Metadata Service (IMDS). In Python:

```python
import requests

response = requests.get(
    "http://169.254.169.254/metadata/identity/oauth2/token",
    headers={"Metadata": "true"},
    params={
        "api-version": "2018-02-01",
        "resource": "api://<APP_ID>",
        "client_id": "<IDENTITY_CLIENT_ID>",
    },
    timeout=5,
)
response.raise_for_status()
token = response.json()["access_token"]
```

The request needs the `Metadata: true` header and `api-version=2018-02-01`. `<APP_ID>` is the client ID of the app registration representing the Claude API audience. The `client_id` parameter selects one identity when an Azure resource has several user-assigned identities, so the developer sets it to the intended identity's client ID.